**`/skill-doctor` in Claude Code**

`/skill-doctor` is a Claude Code command that reports two things for each of your skills: what the skill costs in context and how often it gets used. The report helps you decide which skills to turn off. In an interactive session it opens in the **Stats** tab of the `/plugin` manager. In non-interactive mode, with `-p`, Claude Code prints the report as text instead. The command requires Claude Code v2.1.252 or later and isn't available in sessions that skip feature-flag fetching.

```text
/skill-doctor
```